An instructional designer at a college has watched the campus chatbot go mostly unused. He wonders whether students ignore every AI helper or whether one modeled on their own instructor would draw them in.

Anthropic's case study on Praxis AI offers a comparison. Praxis uses Claude in Amazon Bedrock to create digital twins of professors, which are virtual teaching assistants offering personalized support at any hour. The case study reported that 75% of students regularly interacted with these digital twins. The figure it gave for generic AI tools or chatbots was 14%. If the designer cites the numbers in a proposal, he can describe them as engagement rates reported for Praxis's Claude-powered twins and for generic tools: 75% against 14%.